One user-scoped path in the SMS Campaign tag of the Zoom Phone API is spelled with `user` in the singular. Endpoints under the Users tag, and the endpoints for a user's SMS sessions, start with `/phone/users/`. Listing a user's phone-number opt statuses instead goes to `GET /phone/user/{userId}/sms_campaigns/phone_numbers/opt_status`. The Zoom plugin in anthropics/knowledge-work-plugins records this call under the operation ID `getUserNumberCampaignOptStatus`.